A worker learns that its session should end through its lease heartbeat, so a default stop in self-hosted Claude Managed Agents (beta) takes effect at the next heartbeat. The worker then cancels in-flight tool calls (a Python SDK worker can't cancel synchronous `@beta_tool` tools) and reports the shutdown as confirmed, which marks the work item `stopped`. During the interval between the stop request and that confirmation, the work item's state is `stopping`.